After using a Telegram bot to reach Claude Code, Elena switches to texting her session through iMessage. She keeps looking for the step where she approves herself as a sender, and she also wants her business partner's texts to get through.

She is using the iMessage channel for Claude Code. A channel is an MCP server that pushes messages into a session. Channels, iMessage included, are in research preview, and Team and Enterprise organizations must explicitly enable them.

The Telegram and Discord channels bootstrap their sender allowlists by pairing, but the iMessage channel takes another approach. At startup it detects the user's own addresses from the Messages database and lets them through automatically, so Elena's own messages need no pairing. Her partner is a different case: senders other than the user are added by handle. The implementation is under `external_plugins/imessage` in the `anthropics/claude-plugins-official` GitHub repository.